**Signing Google-account users in with no device preparation**

An IT administrator whose users have Google Workspace or Cloud Identity accounts can connect Claude Desktop on 3P to Google Cloud's Agent Platform (formerly Vertex AI) without any per-device preparation. The work happens centrally: build a Google OAuth client in your own Google Cloud project, and put its client ID and client secret into the managed configuration. There is no Anthropic-supplied or Anthropic-run OAuth client for this flow, so creating your own is necessary. This approach is called in-app Google sign-in.